**Sending a video frame as one buffer or as three planes (Zoom Video SDK for Linux)**

Raw video that an application wants to send may be held in a single buffer or split into Y, U and V planes, and the Zoom Video SDK for Linux accepts either layout. The trailing `int` parameters are identical in both cases: `width`, `height`, `frameLength` and `rotation`. Only the leading arguments differ, being `frameBuffer` alone or `yBuffer`, `uBuffer` and `vBuffer`. In the Zoom plugin's reference (anthropics/knowledge-work-plugins), these are the two overloads of `IZoomVideoSDKVideoSender::sendVideoFrame`.

```cpp
virtual ZoomVideoSDKErrors sendVideoFrame(char* frameBuffer,
                                         int width, int height,
                                         int frameLength,
                                         int rotation) = 0;
virtual ZoomVideoSDKErrors sendVideoFrame(char* yBuffer, char* uBuffer, char* vBuffer,
                                         int width, int height,
                                         int frameLength,
                                         int rotation) = 0;
```